**Two records, two different jobs**

An escape-room booking company is writing a short runbook. Its developer needs to tell teammates where to look for "who marked this security check" and where to look for "why", and she assumes one log in claude.ai answers both.

She needs two entries. The attestation on the Security posture page records how the organization stands on a security control, and holds the comment, the written answer saved with it. Apart from that, the Activity Feed can hold a record of who attested, and this record never includes the comment.

The two are also removed differently. Clearing or replacing the attestation does not delete the Activity Feed record, and neither does deleting the attester's account or the organization. Her runbook can point to the feed for "who", even after a clear, while "why" depends on the comment still being stored.